The Squarespace plugin for Claude includes two domain tools, `squarespace_search_domains` and `squarespace_generate_domain_names`. According to its listing in the Claude marketplace, a user of the plugin can ask Claude whether a domain is available and what that domain costs. The user can also ask for name ideas that fit their business.